The competitive-brief skill in Anthropic's Marketing plugin offers six optional focus areas: messaging and positioning; product and feature comparison; content and thought leadership strategy; recent announcements and news; pricing and packaging, if publicly available; and market presence and audience. A user can name the ones that matter. When the user specifies none, the skill instructs Claude to cover all six.